**Could I queue one last instruction, something like "wrap up and summarize", for an agent session that just ran out of budget?**

Not while it is at the cap. That instruction would be a `user.message`, and a Claude Managed Agents (beta) session at or over its budget rejects it, along with any other event that starts new work. The response is a 400 error that names the events still allowed.

Those are the four that settle work already in progress:

* `user.interrupt`
* `user.custom_tool_result`
* `user.tool_result`
* `user.tool_confirmation`

To get your summary, first update the session with a `max_list_cost` above its consumed list cost, then send the message. Be aware that the accepted update also resumes the work that the budget paused.